Tropical weather can be approached from four angles through one plugin in the Claude marketplace. Active systems are the subject of `xweather_get_current_active_tropical_systems`, storms near a location that of `xweather_get_current_tropical_storms_near_location`, cyclone detail that of `xweather_get_tropical_cyclone_detail`, and past cyclones that of `xweather_get_historical_tropical_cyclones`. All four of these tools come with the Vaisala Xweather plugin, among its 21 listed tools.